# Reply to a teammate: "Why did one approval email the customer twice?"

You asked why our notifier sent two emails after a single Enterprise Frontier Safeguards (EFS) approval on Claude Platform, even though it drops any webhook event whose `id` it has already seen.

The deduplication key is the cause. One change in a customer's EFS status can produce several `user_profile.program_status_updated` events, and each has its own top-level `id`. Both deliveries looked new to the notifier.

It helps to keep the identifiers in the payload apart:

| Field | Sample value |
|---|---|
| `type` | `event` |
| `id` | `whe_8c1d3e7a2f9b4d6e0a5c7f1b3d9e2a4c` |
| `created_at` | `2026-11-20T17:02:41Z` |
| `data.type` | `user_profile.program_status_updated` |
| `data.user_profile_id` | `uprof_011CZkZCu8hGbp5mYRQgUmz9` |
| `data.id` | `uprof_011CZkZCu8hGbp5mYRQgUmz9` |
| `data.organization_id` | `org_011CZkZBj9RsYd3wNcHvKq6t` |

The `whe_` value tells events apart, and it can't link them to a shared change. The `uprof_` value, which appears twice under `data`, points to the customer's user profile.

There is a second flaw: the notifier treats arrival of an event as proof of approval. The payload has no status in it, and the same event also goes out when approval is withdrawn, when a feature becomes `inactive`, or after we end EFS for a customer.

My proposal is to base the email on state. On each event, call `GET /v1/user_profiles/{id}` with `data.user_profile_id`, compare `programs.efs` with the copy we stored, and write to the customer only if the two differ. A second event for the same approval then finds nothing new, and so does an event that comes with no visible change.